**`inference.provider` governs five feature areas**

`inference.provider` names what answers model calls on a self-hosted Claude Managed Agents server: `anthropic`, `bedrock`, `vertex`, `foundry`, or `gateway`. Web tools, inference region, model fallback, fast mode, and async tools all depend on it, and support can vary further by model and region. Before choosing or switching, check feature support and the provider's documentation. If you plan to use risk detection, check the risk detection availability details too. A missing feature doesn't always cause an error.